Late in a sprint, a backend developer at a recruiting firm gets the start notification from Zoom, opens the first connection, sends the greeting message, and sees the socket close at once.

According to the RTMS Bot guide in the partner-built Zoom plugin, part of Anthropic's knowledge-work-plugins repository, this is "Signaling Handshake Fails": the connection closes immediately after the handshake. In an RTMS (Real-Time Media Streams) bot, the signaling WebSocket is the first connection. The bot generates an HMAC-SHA256 signature, sends a handshake message and should receive a session confirmation.

Two of the guide's fixes concern what the bot sends. The developer should verify that the HMAC signature generation matches the Zoom docs. He should also check that the timestamp is current rather than stale. The guide's RTMS docs link is https://developers.zoom.us/docs/rtms/.